**Q: I never know what to put at the top of a chart. What belongs in the headline, and where do details like the dates go?**

According to the data-visualization skill in Anthropic's Data Analyst plugin (anthropics/knowledge-work-plugins), the title should state the insight. Its own example is that "Revenue grew 23% YoY" beats "Revenue by Month". The first tells the reader what the chart found (YoY means year over year), while the second only names the data. The subtitle adds context, such as the date range, the filters applied and the data source. So the finding goes in the title, and the details about which data was used go in the subtitle.